After an outage at her company, Sofia notices from her phone that several MCP servers in her coding session have failed. She expects to have to go home and fix each one at the keyboard.

Her phone is linked through Remote Control, which connects the Claude mobile app or claude.ai/code to a Claude Code session on her computer. The `/mcp` subcommands `reconnect`, `enable`, and `disable` work from both mobile and web, provided the session runs in an interactive terminal. Hers does.

She doesn't have to name the servers one by one. Sent with no server name, this command retries every server that has failed or needs authentication:

```text
/mcp reconnect
```

To target one server she adds its name, as in `/mcp reconnect claude.ai Slack` for the Slack connector.